**Zoom Team Chat app: which variable holds the callback URL, and when do I need it?**

Use `ZOOM_REDIRECT_URI`. The partner-built Zoom plugin in Anthropic's knowledge-work-plugins repository describes it, in its Team Chat environment variable reference, as the callback URL for installs and auth. Its requirement is conditional: the key is needed for the OAuth code flow, whereas `ZOOM_CLIENT_ID` and `ZOOM_CLIENT_SECRET` are simply marked required. To find the value, look in Zoom Marketplace at the OAuth redirect/allow list. It is one of the six standard `.env` keys that the plugin's team-chat skill lists for a Team Chat app.